**Scrolling at a point in the viewport**

Scrolling up, down, left or right in the Claude Messages API browser toolset requires both a direction and a place. The place has to be a `BrowserCoordinateTarget`, meaning an x and y position in viewport pixels, and it goes in `target`. The direction goes in `scroll_direction` as one of `"up"`, `"down"`, `"left"` or `"right"`. This input asks for a rightward scroll:

```json
{
  "scroll_direction": "right",
  "target": { "type": "coordinate", "x": 120, "y": 80 }
}
```

The action that accepts these fields is named `scroll`.